Cyera, an AI Security Platform on the Claude Marketplace, lists "Enable Safe AI Adoption at Scale" among the things customers can do with it. The listing says this works by introducing a comprehensive runtime safety net. According to Cyera, that safety net eliminates the friction of restrictive blocks and lets development and business teams innovate rapidly.